An IT administrator at a design studio sent staff an install link beginning with `vscode:`, and Leila replied that she uses Cursor. The administrator needs the matching address for her editor.

The Claude Code extension, which adds a Claude chat panel beside the files in the editor, has a separate link for Cursor:

```
cursor:extension/anthropic.claude-code
```

Leila opens it and clicks **Install** on the page it brings up. The part after the colon, `extension/anthropic.claude-code`, is identical in the VS Code link, and only the prefix differs. When installation finishes, she opens Claude Code and signs in with a Claude plan that includes Claude Code or with a Claude Console account. The administrator may want to mention that extension marketplaces are third-party software that Anthropic doesn't endorse, maintain, or audit.